`deepeval-otel` is a skill in the DeepEval plugin listed in the Claude marketplace. Its job, in the listing's words, is to "Export raw OpenTelemetry traces from an AI application to Confident AI's Observatory." The skill is meant to trigger when the user wants to send OpenTelemetry or OTLP traces or spans from an application such as an LLM app, an agent or a RAG pipeline.